On a Claude Enterprise plan, someone who is neither an Owner nor the Primary Owner can still add the Microsoft 365 connector and limit its tools. What they need is a custom role in which **Libraries** is set to **Can manage**. This route applies to Enterprise plans, while on Team plans adding the connector and limiting its tools belongs to an Owner or Primary Owner.